**A clone with an SSH remote in a Claude Desktop chat or task**

When Claude runs `git` in a Claude Desktop chat or task and the clone's remote uses SSH, the connection will stop working if the repository is hosted on AWS CodeCommit. The fix has two parts: the user creates HTTPS credentials for CodeCommit, and every clone gets its remote changed to the `https://` URL of its repository. This holds for Claude for Government and Claude Desktop on third-party (3P), with readiness due by January 4, 2027.